**When do credentials get attached in Claude Managed Agents?**

*I figured I had to gather every third-party token before I could even define my agent, so I've been stalled waiting on a teammate for access. Is that really a prerequisite?*

You can start designing now. Credentials in Claude Managed Agents bind at session setup, in the `sessions.create()` call that creates a session (one run of the agent). The agent config, covering tools, skills, model and system prompt, and the environment config, covering the sandbox, can both be worked out before any credential is collected. Keep a note of which credentials your design implies as you go, then have them ready when you set up the session, since that is the point where they bind.